A data engineer types `/model opus` in Claude Code expecting the current Opus, and gets a notice that she is on Claude Opus 4.6. Her administrator's allowlist reads:

```json
{
  "availableModels": ["sonnet", "claude-opus-4-6"]
}
```

On the Anthropic API and Claude Platform on AWS, a family alias (`opus`, `sonnet`, `haiku` or `fable`) resolves to its usual model when `availableModels` permits it. When the list blocks that model, Claude Code substitutes the newest permitted version of the family and shows a notice naming both the requested and substituted models. Here `/model opus` and `--model opus` both select Claude Opus 4.6.

If the list permits no version of the family, the alias is rejected or replaced like any other blocked value. Before v2.1.205, that happened even when the list permitted an older version.